**Q: Our team has always believed that a small, carefully hand-graded test set is the best way to evaluate a Claude app. Is automated grading really worth the drop in quality?**

The advice recorded in Anthropic's Claude Cookbook points the other way. Its guide on retrieval augmented generation (RAG), published July 2, 2024, has an evaluation set of questions with reference answers. One reference answer says that, when you build evaluations for Claude, a larger volume of test cases with automated grading is preferable to fewer test cases with high-quality human grading. Volume with automation is favored over a small hand-scored set. The guide works this way itself: its end-to-end evaluation covers 100 questions, and in the recorded run Claude 3.5 Sonnet did the grading.